**What's the simplest way to print Claude's answer as it's generated, using Python?**

Use `client.messages.stream()` from the Anthropic Python SDK. It is a context manager, so you open it in a `with` statement, and the stream object that it gives you has a `text_stream` iterator that yields the response's text piece by piece:

```python
import anthropic

client = anthropic.Anthropic()

with client.messages.stream(
    max_tokens=1024,
    messages=[{"role": "user", "content": "Hello"}],
    model="claude-opus-5-6",
) as stream:
    for text in stream.text_stream:
        print(text, end="", flush=True)
```

This example calls Claude Opus 5.6. In the `print` call, `end=""` keeps the pieces from being split by newlines, and `flush=True` makes each piece appear on screen as soon as it comes in.